**Empty group picker when setting plugin availability on Claude Enterprise**

The message **No groups in this organization.** appears in the picker when someone tries to set a plugin's availability for a user group and the Claude Enterprise organization has no groups. Groups come from a SCIM sync with the identity provider, or from selecting **Add group**. Either way, the groups offered for plugin availability are the ones listed at **Organization settings > Groups**.